**Welcome note for a new platform engineer: Claude Tag in our Terraform repository**

You will find some unfamiliar resource types in the repository, all starting with `anthropic_beta_claude_tag_`. They belong to Anthropic's Terraform provider, and they declare or import the settings that govern Claude in our Slack channels and workspaces. Behind each one is the Claude Tag API, which the provider calls for us. That API is in beta, under the header `experimental-claude-tag-2026-10-21`, and only Claude Enterprise organizations can use it.

If Terraform is new to you, it is a tool that reads configuration files and manages systems to match them. We chose it for Claude Tag for two reasons. The rest of our configuration was already in Terraform, and we wanted to read a plan before anything about Claude changed in Slack. An edit to Claude's instructions in a channel now gets the same review as an infrastructure change. A team that runs its own pipeline is better served by calling the Claude Tag API to sync settings from version control.

To run the code yourself, you need four things:

1. The Claude Tag API prerequisites must be met.
2. An Enterprise Admin API key goes in the `ANTHROPIC_API_KEY` environment variable, which is where the provider looks for it.
3. The key must carry the `read:claude_tag` scope. Applying changes takes a second scope, `write:claude_tag`.
4. Anthropic's Terraform provider must be installed, with `organization_id` in the provider block set to the ID of our Claude Enterprise organization.

When you request your key, say whether you will be applying changes, so that it is issued with the right scopes.